**I closed Claude Code yesterday in the middle of a task. Is that conversation gone, or can I pick it up again?**

You can get back to it with either of two shell commands, run from your terminal. To continue the most recent Claude Code conversation in the current directory, use `-c`:

```bash
claude -c
```

Since `-c` goes by the current directory, run it from the project folder where you were working. To resume a previous conversation, use `-r`:

```bash
claude -r
```

In short, `-c` continues the latest conversation in this directory, and `-r` resumes a previous one.